After a Claude Tag Bundle is attached in Slack, the response describes a single pairing, either this Bundle with one channel or this Bundle with one workspace. Channels and workspaces are the two target types defined, and further types can be added. The object for that pairing is called a Bundle Target, typed as `BetaClaudeTagBundleTarget`, and the Claude API's beta Attach Bundle endpoint returns it.